**I clicked "Start fresh" and Claude now shows "Download your data" or "Delete your data." If I pick download, does my stuff stay safe on the account?**

No. Both choices end the same way: your personal Claude account closes and its data will be deleted, per Anthropic's data retention practices. This screen is the step after "Start fresh," the option that lets a Team or Enterprise member close a personal account without moving work into the organization. The two buttons differ only in whether you get a copy. "Download your data" gives you a copy of your chats, projects, and memory, without the original files you uploaded. "Delete your data" is for people who don't want a copy.